### The one-reply path for custom tools in Managed Agents

The shortest exchange for a custom tool call in Claude Managed Agents involves one message from the client. Your Python code executes the tool, places its output in a text content block, sets `custom_tool_use_id` to `event.id`, and sends a `user.custom_tool_result`. The confirmation step is skipped. This path applies when the `agent.custom_tool_use` event arrives with `evaluated_permission` equal to `"allow"` (`call_tool` is your own function):

```python
if event.evaluated_permission == "allow":
    output = call_tool(event.name, event.input)
    client.beta.sessions.events.send(session.id, events=[{
        "type": "user.custom_tool_result",
        "custom_tool_use_id": event.id,
        "content": [{"type": "text", "text": output}],
    }])
```